Preparing for a first call with a company such as Northwind takes a summary of its business, its recent changes, the seller's fit and a few opening lines. With the account's folder set as the working folder in Claude Cowork, one request produces all of it, and that request is the account brief prompt:

```
Build a one-page account brief on Northwind. Pull from Salesforce, recent news, the 10-K, their exec LinkedIn posts, and our last call notes. Cover what they do, what's changed in the last quarter, where we fit, and three openers for the first call. Save it to the account folder.
```